Cross Account Access is the IAM-role authentication method for Zoom Video SDK BYOS (Bring Your Own Storage). According to the Zoom plugin for Claude, setting it up begins with entering the role's ARN in this format:

```
arn:aws:iam::YOUR_AWS_ACCOUNT_ID:role/ZoomArchivingRole
```

The customer next obtains the Zoom Account ID, which appears in the help text below the ARN field and can also be retrieved through Zoom's Get Account Settings API.